**Q: Can my host app just auto-invoke MCP tools whenever the model wants one? Some of them seem harmless.**

The Tool Safety principle of the Model Context Protocol (MCP) says that hosts must obtain explicit user consent before invoking any tool. A host is the LLM application that initiates connections, which in this case is your app, and the word "any" includes tools that seem harmless.

The reasoning is that tools, the functions a server offers for the AI model to execute, represent arbitrary code execution and must be treated with appropriate caution. Understanding matters alongside consent: users should understand what each tool does before they authorize its use.